The already-logged-in case comes first when a connector's authorization server decides how to answer Claude's authorization request in sign-up with Claude (beta). The server uses the first case that fits, so an active login to your product is considered ahead of `idp_hint=claude`. For this person, the server can skip to the permission screen, where they allow Claude to access their account with you. Treating them as logged out is a permitted alternative.